Bakers using a production-planning app keep each morning's checklist in a text file. When one asks for an extra proofing step, the app has Claude regenerate the entire checklist and overwrites the old one.

The `insert` command of Claude's text editor tool, `str_replace_based_edit_tool`, adds text at one position instead. Besides `command`, its input has three fields: `path` for the file, `insert_line` for the position and `insert_text` for the new text.

```json
{
  "command": "insert",
  "path": "sourdough.txt",
  "insert_line": 6,
  "insert_text": "Proof for a second time before shaping.\n"
}
```

The application performs the edit, and it must put the text after line 6, not before it. A value of `0` for `insert_line` means the very beginning of the file. Returning numbered lines from `view`, the tool's read command, is essential for precise placement.